"Require trusted devices" is the organization setting that makes a verified device mandatory for Remote Control in Claude Code, the feature for viewing or steering local sessions remotely. An Owner of a Team or Enterprise organization turns it on, and it is found under Organization settings > Capabilities > Remote sessions. Anthropic announced the setting on June 25, 2026 as a beta.